**Claude understands language well, so I can keep our vague ticket categories and let it figure things out, right?**

No, vague categories will limit the results. Claude's ability to route tickets effectively within your system is directly proportional to how well-defined that system's categories are. A clear list of user intent categories, the labels describing what a customer is trying to get done, is crucial for accurate support ticket classification on the Claude API. Put effort into that list before relying on the router. As an example of structure, an "Order-related" category can be broken into order status inquiries, shipping information, returns and exchanges, and order modifications.